**`resolvedModel` on `AgentOutput`**

`resolvedModel` is an optional string on the `Agent` tool's `AgentOutput` in the TypeScript Agent SDK, and its meaning depends on `status`. On a `"completed"` result it names the model the subagent started on. That can differ from the `model` input that was requested when `availableModels` or another override applies. The field requires Claude Code v2.1.174 or later. On an `"async_launched"` result it instead names the model in use when the task moved to the background, a behavior that needs Claude Code v2.1.212 or later.